A graduate student named Tomás is writing a seminar paper on how software agents keep what they have learned. He is stuck on two questions: what a designer should weigh when deciding how an agent stores what it remembers, and what could check that stored knowledge in the gap after one working session ends and before the next begins.

Both questions were taken up at Code w/ Claude 2026, in the session "Memory and dreaming for self-learning agents." It walked through design considerations for memory architectures, which speaks to his first question. For his second, it covered dreaming, explaining how dreaming verifies memory and enriches it between sessions. The setting was Claude Managed Agents, and the session's theme was how memory and dreaming make them self-learning systems.

Tomás can watch the recording from the session's page on claude.com and take notes on each topic.